`/status`, run inside a Claude Code session, includes a Self-exec entry that verifies a corporate launcher, the script named in `CLAUDE_CODE_PROCESS_WRAPPER` that Claude Code uses to start its own processes. The entry shows the resolved launch command and warns when the running background service doesn't match it. Once you unset the variable, `/status` stops showing the entry, but `claude daemon status` still prints the same information from the shell. The check matters because versions before v2.1.208 ignore the variable and start every process unwrapped, and Windows ignores it too.